**Five mistaken beliefs about the Anthropic C# SDK, corrected**

**"Every failure is an `AnthropicApiException`."** That type is for error responses from the Claude API. When the SDK cannot connect, it throws `AnthropicIOException` instead. The common ancestor of these and the SDK's remaining exceptions is `AnthropicException`.

**"The HTTP status alone decides whether a retry happens."** An `x-should-retry` header with the value `true` or `false` overrules the status when a response includes it. A different header, `retry-after`, sets how long the SDK waits between attempts. Otherwise the wait is a short exponential backoff.

**"A non-streaming request always has 10 minutes."** Ten minutes is the default, but setting `MaxTokens` below 20,000 shortens it, down to 30 seconds.

**"A different timeout requires a second client."** The `Timeout` option, a `TimeSpan`, can be set when the client is built or for one method call. Below, `parameters` is a `MessageCreateParams`.

```csharp
AnthropicClient client = new() { Timeout = TimeSpan.FromSeconds(42) };

var message = await client
    .WithOptions(options => options with { Timeout = TimeSpan.FromSeconds(120) })
    .Messages.Create(parameters);
```

**"MCP tools must be rewritten before Claude can use them from C#."** Tools from the MCP C# SDK, the `ModelContextProtocol` library, work directly with an `AnthropicClient` exposed as an `IChatClient`, the interface from `Microsoft.Extensions.AI.Abstractions`.

```csharp
IChatClient chatClient = client.AsIChatClient("claude-opus-5-6")
    .AsBuilder().UseFunctionInvocation().Build();

McpClient learningServer = await McpClient.CreateAsync(
    new HttpClientTransport(new() { Endpoint = new("https://learn.microsoft.com/api/mcp") }));

ChatOptions chatOptions = new() { Tools = [.. await learningServer.ListToolsAsync()] };

Console.WriteLine(await chatClient.GetResponseAsync("Explain IAsyncEnumerable", chatOptions));
```